Long jobs in Claude Code can be interrupted by the two-hour limit on a background command or by low memory. Version 2.1.349 addressed both cases. If low memory stops a background command, Claude is able to restart it, either to go on waiting or to pick the job back up. At the two-hour mark, Claude can continue to wait or resume the job, an improvement listed for cloud sessions, `-p` sessions and Agent SDK sessions.